**New to this, so bear with me. My app streams a long market report to the screen, and Claude refused about halfway down. If another model takes over, what should my reader end up seeing?**

One report, written by the model that took over. This assumes that the request enables Resumable Messages, a Claude API beta (header `resumption-2026-10-08`), and that no tool result follows the half-written text. In that case the new model doesn't see the partial report. It begins the text again after the `fallback` block, which marks where the models changed. Clear the first half-report from the screen so that the reader doesn't get it twice. Your conversation history is handled differently: leave the complete blocks of the first copy in `messages`, unchanged, for later requests.